`_additionalProperties()` is the method on an Anthropic Java SDK response object that exposes properties the Claude API returned but that are undocumented. It returns a `Map<String, JsonValue>`, keyed by property name, where `JsonValue` (`com.anthropic.core.JsonValue`) is the SDK's class for an arbitrary JSON value. Below, `client` is an `AnthropicClient` and `params` is a `MessageCreateParams`.

```java
import com.anthropic.core.JsonValue;
import java.util.Map;

Map<String, JsonValue> additionalProperties = client
    .messages()
    .create(params)
    ._additionalProperties();

JsonValue secretPropertyValue = additionalProperties.get("secretProperty");
```